An IT administrator at a mid-sized architecture firm picked a security tool for the company's Claude Enterprise account, but no Claude conversations or activity have appeared in it. She wonders what step is missing.

On Claude Enterprise, two conditions must both be met before Claude can share data with a security or compliance tool. First, the organization's Primary Owner has to turn on the Claude Compliance API. Second, the tool has to be connected. According to Anthropic's changelog, once both are done, Claude can make two kinds of data available to that tool: conversation content and activity events.

If the administrator is not the Primary Owner, her next move is to ask that person to turn on the Compliance API, and then to confirm that the tool is connected.